**How a Cloud Storage bucket is identified in Google-managed project data controls**

Two strings identify a Cloud Storage bucket in the Claude API's beta Data Controls API for Google-managed projects. One is the decimal number of the Google Cloud project holding the bucket, given as a string; the other is the name that the bucket has in Cloud Storage:

```
project_number: string
bucket_name: string
```

The objects built from this pair are `BetaGoogleManagedProjectBucketReference` and `BetaGoogleManagedProjectEffectiveBucket`.